**When I reject a tool call in Claude Managed Agents, can I tell the agent the reason? A bare "no" feels unhelpful.**

Yes, through `deny_message`. The `user.tool_confirmation` event, which your client sends to decide on a call awaiting approval, has a `result` field with two possible values: `'allow'` and `'deny'`. Alongside a denial you can add the optional `deny_message`, and its text is surfaced back to the agent so the model learns why the call was refused. In TypeScript, with `event` as the pending tool-use event:

```ts
await client.beta.sessions.events.send(session.id, {
  events: [{
    type: 'user.tool_confirmation',
    tool_use_id: event.id,
    result: 'deny',
    deny_message: 'Run the tests before pushing.',
  }],
})
```

The field goes only with `result: 'deny'`, so leave it out when you allow a call.